The simple tool call, Pattern 1 in the plugin-dev toolkit's MCP tool-usage reference for Claude Code plugins, is a single call to an MCP (Model Context Protocol) tool with validation. Its instructions check that the user supplied the required fields, call the tool with the validated data, look for errors, and display a confirmation.

```markdown
Steps:
1. Validate user provided required fields
2. Call mcp__plugin_api_server__create_item with validated data
3. Check for errors
4. Display confirmation
```